**How to Match a beehiiv Task to a Tool in the Claude Connector**

The beehiiv connector lets a user bring a beehiiv workspace into Claude in order to draft, design, analyze and more. Setup starts at the connector's listing in the Claude marketplace on claude.com, where the "Add to Claude" button installs it. The connector exposes tools, meaning named operations on the workspace, and their names indicate the kind of task that each one fits.

**When the work concerns a post.** Copying a post points to `duplicate_post`. Changes point to `edit_post` or `edit_post_content`.

**When it concerns a post template.** The matching trio is `duplicate_post_template`, `edit_post_template` and `edit_post_template_content`.

**When it concerns a page.** The tool named for pages is `edit_page`.

**When it concerns a community.** An invitation corresponds to `create_community_invite`, and banning a member corresponds to `ban_community_member`.

**When it concerns a podcast.** The connector has separate deletion tools for the two levels, `delete_podcast_episode` for an episode and `delete_podcast_show` for a show.

**When it concerns a segment.** Adding a segment to a newsletter list corresponds to `add_segment_to_newsletter_list`.

As an illustration, a newsletter writer who wants a new post modeled on an earlier one has a task that lines up with two names in sequence: `duplicate_post` for the copy, followed by `edit_post_content` for the new text.